**What `2607:6bc0::/48` refers to**

The IPv6 block `2607:6bc0::/48` is the address range attributed to Anthropic, the company behind Claude. That value appears as the correct answer to one of the 100 test questions in the end-to-end evaluation of the Claude Cookbook guide on retrieval augmented generation, which was published on July 2, 2024 and uses the Claude documentation as its knowledge base.